How does a developer benchmarking Claude models for a legal-themed trivia game know which model answered each question? His script records the name that it sent in the request and assumes that settles it.

The evidence is in the reply. A Claude API response carries a `model` field, and the eval harness should read that value from the response, first on a smoke case (one quick trial request), then as an assertion on every call.

One kind of difference is acceptable: documented alias-to-snapshot resolution, where the requested alias comes back as the snapshot it stands for. Any other mismatch, such as a provider fallback or a capacity reroute, fails the attempt loudly. The attempt goes to the `errors.jsonl` sidecar file with the failure class served-model mismatch and stays out of `results.jsonl`, where graded rows are kept.